Packing several items into one request and running independent tasks concurrently both help a Claude API job finish sooner. Each has its own catch. Rate limits become the bound on how much faster the job can go, and packing changes what the model reads, so a packed version counts as a win only once the project's eval shows that quality held and a measurement shows that the wait fell.